On some mornings, a greenhouse operator's Java console shows a watering plan that begins partway through. The code posts the question to an agent on Claude Managed Agents and only afterwards starts listening for what comes back.

The order is backwards. A Managed Agents event stream delivers nothing that happened before it opened, so anything the agent did in the gap never reaches the listener. With the Anthropic Java SDK, call `streamStreaming(session.id())` first and send the user message from inside the try block:

```java
try (var stream = client.beta().sessions().events().streamStreaming(session.id())) {
    client.beta().sessions().events().send(session.id(), EventSendParams.builder()
        .addEvent(BetaManagedAgentsUserMessageEventParams.builder()
            .addTextContent("Plan today's watering schedule")
            .build())
        .build());
    // read events from stream
}
```

`EventSendParams` wraps what is being sent, and `BetaManagedAgentsUserMessageEventParams` is the user message itself. Both classes come from `com.anthropic.models.beta.sessions.events`.